Four steps set up self-hosted Claude Managed Agents sandboxes on `runc`, the standard container runtime, for Kubernetes nodes that support neither gVisor nor Kata. The operator begins by reserving nodes for sandboxes and finishes by installing or updating the sandbox chart. In between, a class is created and then named in the sandbox values file, `cma-values.yaml`. That class picks the runtime for sandbox pods as well as the nodes they use, and its Kubernetes kind is RuntimeClass.